**Q: How do I undo an import in Claude Desktop?**

In Claude Desktop connected to Claude for Government, go to **Settings** and open the **Import & export** page. Find **Import history**, then click **Remove** beside the import you want gone, or **Remove all** to clear every import in the list. A dialog tells you how many conversations and projects will be deleted before you confirm.

Check one thing first. Any imported conversation that you've continued since the import is deleted too, along with the new messages in it, and the removal can't be undone. Imported projects' files are not deleted and remain on your computer until you delete them yourself.